**Q: I assumed the actor on a compliance activity is always a user. How does the feed represent an API actor?**

A user is only one of the actor kinds. In the Compliance API's sample response for `GET /v1/compliance/activities`, the activity's `actor` object describes an API actor, marked by `"type": "api_actor"`:

```json
"actor": {
  "api_key_id": "api_key_id",
  "ip_address": "ip_address",
  "user_agent": "user_agent",
  "type": "api_actor"
}
```

Alongside `type`, that example carries `api_key_id`, `ip_address`, and `user_agent`. The values shown are placeholders. The schema defines `actor` as one of several kinds, including `APIActor`, `UserActor`, and `UnauthenticatedUserActor`, so check which kind you received before reading these three fields.